HTTP 500 is all a pharmacy supplier's restocking agent gets when it calls the stock-level tools on a private server. The stack is an MCP tunnel on Claude Platform (research preview), run with Docker Compose. In the logs of cloudflared, the container that holds the outbound connection to the tunnel edge, one line stands out: `No ingress rules were defined`.

This combination means cloudflared has no local target, so it has nowhere to hand incoming requests. The repair is two additions to the cloudflared service. The first is a flag naming the target:

```
--url http://localhost:8080
```

The second is a network setting that refers to the proxy service:

```yaml
network_mode: "service:mcp-proxy"
```

The developer adds both to the cloudflared service definition, leaving the `mcp-proxy` service itself as it was for this fix.